Hana leads a small research team that uses Claude Code through Amazon Bedrock. She points it at a model the team hasn't used before, and the first request fails with `AWS authentication failed` and a 403. Her AWS sign-in is only minutes old, and this time the hint in the middle of the message talks about the model.

When the 403 is Amazon Bedrock's answer that you don't have access to the model with the specified model ID, Claude Code changes the hint. Instead of the usual advice, it tells you to enable the model for your account and region in the Amazon Bedrock console.

Hana's fix is therefore in that console: enable the selected model for the account and region her requests use. Refreshing credentials wouldn't help here, because a refresh fixes only an expired token.